At a ferry company, a dispatcher asks the planning assistant to rework next month's crew roster and check today's tide. Claude Opus 4.8 calls both custom tools together. The tide lookup finishes instantly, yet the screen shows only a spinner for five minutes, and her follow-up about a delayed sailing sits unanswered.

This is how ordinary tool results behave on the Claude Messages API. The conversation stops until the slow tool returns, and Claude Opus 4.8 receives no results before then, including those of quicker tools called at the same time.

Async tools lift that block. The app answers the roster call right away with a `tool_result` block whose `status` is `"running"`, and the tide call gets its ordinary result. Claude Opus 4.8 can then use the tide data and answer the follow-up. The finished roster is sent later in another `tool_result` block.